A code-migration service has a working handler for cut-off output, tool calls and declined requests. The team now enables a beta that lets one long turn stretch across multiple calls, and asks whether the handler can stay unchanged.

Part of it has to change. The feature is Resumable Messages, in beta on the Claude Messages API, where one turn can span several requests. The handler branches on `stop_reason`, the response field that says why Claude stopped. For a request that enables Resumable Messages, that feature's own handling replaces the standard steps for five values:

- `max_tokens`: the request's token limit was reached.
- `tool_use`: Claude is calling a tool.
- `pause_turn`: a server-tool loop hit its iteration limit.
- `refusal`: Claude declined to respond.
- `model_context_window_exceeded`: the context window filled.

Requests that don't enable Resumable Messages keep the standard steps, so the service needs to track which kind it sent.